**Why 5000 is not a valid poll wait**

A wait of 5000 milliseconds is out of range for the self-hosted work poller in Claude Managed Agents (beta), as is 0. The accepted span is 1 to 999 milliseconds, and the poller sits at 999ms unless you choose otherwise. Waiting longer for work needs no larger number, since the Python, TypeScript and Go helpers poll again on their own after each poll returns. The option that sets the wait is `block_ms` (TypeScript: `blockMs`; Go: `BlockMs`).